The new version of Claude projects, in public beta on Team and Enterprise plans, runs each piece of work in its own thread. All threads share the project's instructions. Cloud threads get one thing more: they start with the project's memory. The project's files are kept in Context. Each new project is private to the user who creates it and isn't shared with other members of the organization.